Session polls and session interpreters follow the same scope pattern in the Zoom Events API, as recorded by the granular OAuth scopes reference of the partner-built Zoom plugin in Anthropic's knowledge-work-plugins GitHub repository. Each has a list endpoint with a read scope and a "create or update" endpoint with an update scope. All four scopes also come with `:admin`.

| Endpoint | Scope |
|---|---|
| List session polls | `zoom_events:read:list_session_polls` |
| Create or update session polls | `zoom_events:update:session_poll` |
| List session interpreters | `zoom_events:read:list_session_interpreters` |
| Create or update session interpreters | `zoom_events:update:session_interpreter` |